A restaurant owner is opening a second location, and the plan exists only in his head. He can ramble about permits, hiring, the kitchen fit-out and the menu, jumping from one to the next, but he has never put the steps in order or written down who handles what.

Claude Whiteboards, which Anthropic announced in beta on November 10, 2026, addresses this kind of disorder. It is a shared board where a team and Claude brainstorm together. A user can talk through a messy plan out loud, and Claude can lay it out as a timeline with owners and dates.

So the owner speaks the plan as it comes to him. Claude can then arrange it into a timeline showing who owns the work and when it falls.